**Worked example: a Java service and a Rust worker share one agent**

Suppose a company has a Java backend and a Rust background worker, and both need to reach the same Managed Agents agent on Claude Platform. Managed Agents is the part of the platform built around agents, sessions and environments, and the SDK support for it is in beta.

*Step 1: confirm that both languages are covered.* Anthropic publishes eight SDKs, for Python, TypeScript, Java, Go, Ruby, C#, PHP and Rust. Their repositories sit under `github.com/anthropics/`, so the two that this team needs are `anthropic-sdk-java` and `anthropic-sdk-rust`. The other six are `anthropic-sdk-python`, `anthropic-sdk-typescript`, `anthropic-sdk-go`, `anthropic-sdk-ruby`, `anthropic-sdk-csharp` and `anthropic-sdk-php`.

*Step 2: confirm that the endpoints are covered.* The SDKs include beta bindings for `/v1/agents`, `/v1/sessions`, `/v1/environments` and related resources, so both codebases have SDK support for those paths.

*Step 3: find the entry point.* Java and Rust reach agents in the same way, through a chain of method calls:

```
client.beta().agents()
```

Both `beta` and `agents` take parentheses in these two languages.

*Step 4: look up exact signatures.* The Rust developer opens `api.md` in the `anthropic-sdk-rust` repository, which lists the method signatures. The Java developer looks through the Java repository for the beta classes and builders.

*Step 5: identify the types.* In both SDKs the Managed Agents types start with the prefix `BetaManagedAgents`, so a repository search for that string finds them. The Go, C# and PHP SDKs use the same `BetaManagedAgents*` naming, for example on Go event types and PHP params. If the company later adds a C# component, that SDK installs as a NuGet package.